The `settings` block inside `ElasticsearchBM25.create_index`, from the Claude Cookbook guide "Enhancing RAG with contextual retrieval" (September 13, 2024), configures the Elasticsearch index used for Contextual BM25, the keyword half of the guide's hybrid search. It has three entries in Python: the default analyzer is of type `english`, the default similarity is `BM25` (a probabilistic keyword ranking function), and `index.queries.cache.enabled` is `False`.

```python
"settings": {
    "analysis": {"analyzer": {"default": {"type": "english"}}},
    "similarity": {"default": {"type": "BM25"}},
    "index.queries.cache.enabled": False,
},
```